Marcus, a developer testing the Common Room plugin's manager-report skill, tries to narrow a research count to one kind of rep activity and gets an error back: "applies only to repAction metrics". He wants to know which queries accept that filter.

Only two metrics do. `actions` is an action count and `records` is a count of distinct records, and both are filtered by `repMetrics`. The filters `filters.repMetrics` and `sepDestinations` work only with `actions` or `records`; passing them with any other metric produces the error Marcus saw.

These two metrics also have the longest list of groupings. They accept any of rep, team, segment, sepDestination, repMetric, actionType, recordType, month or week. To get a filtered trend, Marcus can query `records` by `["week","repMetric"]` with this filter:

```
repMetrics: ["contactsResearched","tasksMarkedDone"]
```